**Plan review: comments on a draft Claude Enterprise measurement plan**

An admin circulated this draft before members had access to Claude.

> 1. Each team must hit a monthly quota of chats per active member.
> 2. A rising chat count will be reported as proof of what Claude delivered.
> 3. Lagging teams will be discussed if and when they appear.
> 4. The admin sets the final checkpoints.

**On line 1.** Remove the quota. Adoption numbers in Claude Enterprise analytics are diagnostics and not targets to manage, and once a diagnostic becomes a quota, members optimize for the number instead of the work. Keep chats per active member as a depth signal, meaning a measure of how much each active member relies on Claude. If it comes in low for a group, investigate fit: do that group's surfaces and connectors match its workflows?

**On line 2.** A chat count cannot carry this claim. Depth signals, like breadth signals (which cover how many members use Claude), are leading indicators. They show that Claude is in use, not what the use produced. Report them next to the outcomes of the work itself.

**On line 3.** This decision can be made today, even with no usage data. Name the one group you most expect to lag, and write down the first thing a flat number there would prompt you to do.

**On line 4.** Present the plan to stakeholders as a draft and finalize the checkpoints with them. Unit leaders own what their teams can absorb, so the checkpoints should not be settled by the admin alone.